**Q: What do I need on hand to build my own eval in "Introduction to Evals"?**

Three things are required for your own eval in the Claude Academy course "Introduction to Evals":

- a Claude Console account
- an API key
- real inputs with expected answers

The course's code calls the Claude API. The third item follows from how the course defines an eval: a test on your own cases that gives you a number to decide from. Your real inputs are those cases, and they need expected answers to go with them. You build this eval after the lessons, the same way the fictional consultancy Meridian built its own, and there is no script to download for it.